A maximum of 2 sentences per level is the space allowed, inside each tiered activity block, for a callout telling the teacher the common misconceptions, a conferring move and a signal for pulling a small group. Separately, the Investigation or claim-evidence-reasoning (CER) task must contain a prompt that brings out the tension between what students previously thought and what they observed. In the science reference of Anthropic's `k12-lesson-differentiation` skill, these are the per-level misconception notes and the sensemaking conflict prompt.